Responsibility for an MCP server's OAuth tokens in Claude Managed Agents (beta) is split in two. You acquire the first pair, an access token and a refresh token, by following the MCP server's own documentation, since the steps vary by server. You then save them as an `mcp_oauth` credential in a vault, the credential store that Anthropic manages. Renewal after that is automatic on Anthropic's side and goes through the credential's `refresh.token_endpoint`.